Resumption token size is variable in Resumable Messages (beta, Claude Platform): the token, which continues a stopped turn, gets bigger as the incomplete block gets bigger. For that reason it shouldn't be stored in a column or header that has a size limit. Its size counts toward the request size limit, which on a cloud platform means that platform's own limit. When the resuming request wouldn't fit in the request size limit or the context window, the response comes with no token.